**My Claude Code question timeout never fires. Is it broken?**

*`askUserQuestionTimeout` is `60s`. I watched the terminal for three minutes, touched nothing, and the question stayed open.*

That's probably expected behavior. The setting auto-closes unanswered multiple-choice questions from Claude Code's `AskUserQuestion` tool, but its timer doesn't count down while your terminal reports that its window is focused. Watching a focused terminal therefore holds the question open. When the timer is running, a countdown appears for the final 20 seconds, and pressing any key restarts it. Check also whether you're in a background session, in screen reader mode, or connected to Remote Control, because questions there wait until you answer them.